Marcus maintains a nightly reporting script that calls Claude Code with a stored claude.ai sign-in. He wants to learn when that login runs out before a job fails because of it.

Claude Code 2.1.318 added the date a stored claude.ai sign-in ends in two places. This command shows it as `loginExpiresAt`:

```bash
claude auth status
```

JSON results from `claude -p`, the command used for unattended runs, carry the date as `credential_expires_at`, so his script can read it from each result. If Marcus uses `claude -p` with text output instead, the same release prints a one-line warning on stderr, starting 10 days before the stored sign-in ends. He should keep stderr in his job logs so that he sees it.